**Three values worth rereading before you go on**

Deleting the storage destination (the Claude Console's record of your bucket) and reconnecting is the sole way to revise three entries once you've moved past them while setting up a Google Cloud bucket for Enterprise Frontier Safeguards (EFS, beta). They are the project number, a new bucket name unlikely to be taken, and the region. For the region, check that `constraints/gcp.resourceLocations` permits it, whether you keep the default `us-east5` or pick another. The point of no easy return is **Continue** in the **Connect storage** dialog.